**Picking an auth library for Claude sign-in. Will a generic OpenID Connect client do, and does it need PAR support?**

Look for one that implements OpenID Connect Core 1.0, which the sign-in flow and the ID token follow, and OpenID Connect Discovery 1.0, which the discovery document follows. Support for pushed authorization requests (PAR, RFC 9126) is optional, so a library without it isn't ruled out.

Check the library against the two known exceptions. First, ID tokens default to ES256 signatures, while OpenID Connect's default is RS256. Second, your app can't require a new sign-in.

Signing in with Claude is a Beta Service. Its endpoints, parameters and behavior can change during the beta, and it might not be suitable for production use.